After a dependency upgrade, Mei's TypeScript project reports a wall of type errors. She runs the compiler, pastes the output to Claude, accepts the fixes, runs it again, and has repeated that cycle all afternoon.

That loop can go to a dynamic workflow in Claude Code, a script Claude writes that directs subagents in the background. A workflow can repeat until a stop condition is met. In this shape it runs a checker, repairs whatever failed, and goes round again until the check passes or progress stalls. Mei types:

```text
use a workflow to run tsc --noEmit and keep fixing the reported errors until the type check passes or two rounds in a row make no progress
```

The prompt gives two exits: success, or two consecutive rounds without improvement. Her session remains responsive meanwhile. If she is on the Pro plan, she first turns on the Dynamic workflows row in `/config`.